Lena administers the Ubuntu laptops of a small robotics team. The engineers want operating-system limits on the shell commands Claude runs, and she is about to draft an AppArmor profile for it by hand.

She can skip the drafting. The feature the engineers want is Bash sandboxing in Claude Code, which restricts where Claude's shell commands write and which websites they connect to. The Claude Code docs supply an AppArmor profile for Ubuntu on the "Troubleshoot Bash sandboxing" page, the same page used to look up error messages from commands that fail in the sandbox.

Because Ubuntu is Linux, two packages must be installed before an engineer runs `/sandbox` in Claude Code and chooses a sandbox mode. Bash sandboxing isn't a security boundary, so limiting what Claude Code itself can reach calls for a container or virtual machine.